**Q: Quick sanity check. If I broadcast something on the Zoom Video SDK command channel and somebody joins five minutes later, they just never see it, correct?**

Correct. The command channel, which carries custom messages between participants in a Zoom Video SDK session, does not persist its commands. A participant who joins late will not receive anything that was sent before they arrived. The Web example in the Zoom plugin of Anthropic's knowledge-work-plugins repository notes this alongside the channel's other limits. So if you call `cmdClient.send(message)` to broadcast and a new user enters the session afterward, that earlier message is not delivered to them.